"Which exact string goes in the model field?" A backend developer at a travel agency is stuck on that question. She is adapting the Claude Cookbook recipe for summarizing web page content so that agents get brief versions of destination pages, and she has been guessing at names.

The recipe calls Claude Haiku through the Claude API with the model ID `claude-haiku-5-5`. A model ID is the string that tells the API which model should answer. The recipe stores it in a constant during setup and passes it to the request made with the Anthropic Python library:

```python
from anthropic import Anthropic

client = Anthropic()
MODEL_NAME = "claude-haiku-5-5"

messages = [{"role": "user", "content": prompt}]
response = client.messages.create(model=MODEL_NAME, max_tokens=2048, messages=messages)
```

Here `prompt` holds the fetched page content and the request for a summary. Her script needs the ID written only once, in `MODEL_NAME`.